**Our finance dashboard calls `float()` on the Claude Enterprise limit values and prints them. Anything wrong with that?**

Two things. First, the Spend Limits API (for Claude Enterprise organizations) returns every monetary value as a string in minor units of your organization's billing currency. For USD the minor unit is the cent, so `"50000"` stands for $500.00 and printing it raw overstates the figure a hundredfold. Second, binary floating-point is best avoided for large values. Parse the string as a decimal, then divide by 100 to show dollars. In Python:

```python
from decimal import Decimal

amount = "50000"
dollars = Decimal(amount) / 100
print(f"${dollars:.2f}")  # $500.00
```

The same format covers both `amount` and `period_to_date_spend`.